**Can IAM stop people from submitting batches or uploading files to the workspace where our ZDR data goes? We're on Claude Platform on AWS.**

Yes. For a workspace that handles Zero Data Retention (ZDR) data, which must not persist server-side, write a Deny statement on two actions and point it at that workspace's ARN:

- `aws-external-anthropic:CreateBatchInference` authorizes `POST /v1/messages/batches`, so denying it blocks batch processing.
- `aws-external-anthropic:CreateFile` authorizes `POST /v1/files`, so denying it blocks file upload.

Be clear about the limit: only creation is blocked. Getting, listing and deleting files, and getting, listing, canceling and deleting batches, are separate actions, and they stay undenied until you add them to the statement. The Deny also grants nothing by itself, so attach it alongside an Allow policy such as `AnthropicInferenceAccess`.